**Where are all the places the git proxy setting might be hiding on my runner? I want it gone.**

Check two places on a Claude Code self-hosted runner. One is the runner's command, where you delete `--use-anthropic-git-proxy`. The other is the runner's environment, because `CLAUDE_RUNNER_USE_GIT_PROXY=1` also turns the Anthropic git proxy on. If you defined that variable in a pod spec, a Compose file or somewhere similar, take it out there. In a shell, clear it with:

```bash
unset CLAUDE_RUNNER_USE_GIT_PROXY
```

Removing the setting is only the first step. The runner also needs git credentials, network access to its git hosts, and a restart. Self-hosted environments are in public beta on Team and Enterprise plans.